The project tag endpoints in the Admin API don't serve projects that claude.ai creates for a feature of its own. Requests for those projects return a `404` error. The endpoints are in beta for eligible Claude Enterprise organizations, and they read and set project tags, which are labels like `cost_code` = `CC-4410` that reports use to group usage and cost. They otherwise work with classic projects and with projects in the new projects experience.